Anthropic's guide "Claude for the legal industry" names three Claude products that legal teams and law firms can use. Claude serves for chat and research. Claude Cowork is for matter-level work across files and apps. Claude for Microsoft 365 covers the hours spent in Word, Excel, PowerPoint and Outlook.